A law office manager who owns the firm's Claude Team account decides new work should no longer start in the mode where Claude proceeds without asking. She turns off **Start new tasks in "Automatically approve" mode** in **Organization settings > Capabilities**. The next morning a paralegal's Cowork sessions behave just as before, and the weekly scheduled task is unchanged too.

This is expected on Team and Enterprise plans. Turning that setting off leaves two things untouched: scheduled tasks, and members who have already picked a mode. The paralegal had chosen "Automatically approve" earlier, so the change didn't reach him, though he can switch within any session. To keep members from using the mode, she would turn off the other setting, **Allow "Automatically approve" mode**, which removes it from their selector.